Searching files, pushing to a repository and posting to an external API are very different actions, yet a harness (the code handling a Claude API agent's tool calls) can receive all of them in identical form: an opaque command string. That happens when they run through one general tool that lets Claude do almost anything programmatically. This tool, wide in reach and uniform in call shape, is the bash tool.